With `blockReadsOutsideWorkingDirectories` on in a Claude Desktop Code session where the sandbox runs, shell commands lose sight of home-folder files outside the working directories (the session's folder plus any allowed roots), apart from the user's main git configuration files. The hidden files include `~/.ssh`, stored git credentials, included git configuration files, signing keys, and the target of a symlinked git configuration file. Any git operation that needs one of them fails until the user re-opens the path in their own Claude Code settings. The key requires Claude Desktop 1.46388.1 or later and Claude Code v2.1.257 or later.